Reviewing a teammate's infrastructure change for a hiking-trail recommendation app, an engineer counts three new items in Google Cloud: a bucket, a key, and some custom roles. Nothing in the change says who receives those permissions, and she suspects a piece is missing.

She is right. For Enterprise Frontier Safeguards (EFS, in beta), customer-owned storage on Google Cloud Storage takes four items, each created by the customer in its own cloud account:

- the Google Cloud Storage bucket
- an encryption key
- custom roles
- grants to Anthropic's accounts

The key encrypts the bucket. The grants are what give Anthropic access to it, and they are the item that the change left out. She asks her teammate to add the grants to Anthropic's accounts before approving.